**Why an unrefreshed MCP webhook subscription disappears**

A webhook subscription stored under a time-to-live vanishes when its key expires, which happens if the client never renews it. Renewal reuses the method that created the subscription. The client repeats the request with the same key, the server extends the TTL, and the reply carries an updated `refreshBefore`, a `cursor` and a `deliveryStatus`. That repeated request is `events/subscribe`, as shown in the GitHub server example of MCP SEP-3415, the Events extension created 2026-10-05.